Sending Claude a 1000x1000 px picture uses 1,296 tokens, from 36 patches across times 36 down, while a 200x200 px one uses 64, from 8 times 8. These counts arise because Claude works on 28×28-pixel blocks instead of individual pixels, giving `⌈width / 28⌉ × ⌈height / 28⌉` blocks per image. Each such block is called a visual token.